# Design note: pairing reads with writes across beta resources (Anthropic Python SDK)

A wrapper over the Anthropic Python SDK's `client.beta` namespace cannot assume that every resource has the same set of methods. Four beta resources show how `retrieve` is paired with different companions.

**Skills pair retrieve with create.** `client.beta.skills.retrieve(skill_id)` sends GET /v1/skills/{skill_id}, and `client.beta.skills.create(**params)` sends POST /v1/skills. Either way the caller receives a `BetaSkill`, so one function can handle both results.

**Google data controls pair retrieve with update.** On `client.beta.user_profiles.providers.google.data_controls`, the identifier is the `user_profile_id`. A single path, /v1/user_profiles/{user_profile_id}/providers/google/data_controls, serves `retrieve(user_profile_id)` with GET and `update(user_profile_id, **params)` with POST. The return type of both is `BetaGoogleManagedDataControls`.

**Compliance review cases pair retrieve with respond.** On `client.beta.compliance.review.cases`, `retrieve(case_id)` sends GET /v1/compliance/review/cases/{case_id}, and `respond(case_id, **params)` sends POST /v1/compliance/review/cases/{case_id}/respond. Each gives a `BetaComplianceReviewCase`. The third method, `list(**params)`, sends GET /v1/compliance/review/cases and gives a `SyncPageCursor[BetaComplianceReviewCase]`.

**Eligibility lists have three GET methods.** On `client.beta.user_profiles.eligibility_lists`, each method has its own return type, so the wrapper needs three branches. `retrieve(eligibility_list_id)` reads /v1/user_profiles/eligibility_lists/{eligibility_list_id} into a `BetaEligibilityList`. `list(**params)` reads /v1/user_profiles/eligibility_lists into a `SyncPageCursor[BetaEligibilityList]`. `download(eligibility_list_id)` reads /v1/user_profiles/eligibility_lists/{eligibility_list_id}/content into a `BinaryAPIResponse`. Although this resource is nested under user profiles, its paths contain no `user_profile_id`.

The four single-object reads each take one identifier, with `client` as the SDK client:

```python
client.beta.skills.retrieve(skill_id)
client.beta.user_profiles.providers.google.data_controls.retrieve(user_profile_id)
client.beta.compliance.review.cases.retrieve(case_id)
client.beta.user_profiles.eligibility_lists.retrieve(eligibility_list_id)
```